**Using a model that lacks global endpoint support**

Model Garden's "Supported features" listing tells you whether a model on Google Cloud's Agent Platform (formerly Vertex AI) works on global endpoints. It is the place to look when Claude Code, configured with `CLOUD_ML_REGION=global`, answers with a 404 "model not found". You can replace the model by setting `ANTHROPIC_MODEL` or `ANTHROPIC_DEFAULT_HAIKU_MODEL` to one that is supported globally. To keep the model, assign it a regional or multi-region location with the per-model `VERTEX_REGION_CLAUDE_*` environment variable.